**Setup token revocation in three steps**

Setup token revocation on a Claude Enterprise MCP tunnel is paired with a check of the tunnel's certificate authorities (CAs). An Owner is a user with the Owner or Primary Owner role in claude.ai.

1. An Owner revokes the token under **Setup tokens** on the tunnel's page, unless it is already revoked.
2. The engineer prints the CA fingerprint of each install.
3. The Owner compares those fingerprints with **Certificates** on the same page.

Do the sequence once for each setup token. A tunnel for which no setup token was ever created skips it.